A long-haul truck driver hears from his sister, a hospital nurse, about a tool made for people in trouble with a state licensing board. He assumes it covers only medical staff and asks her whether someone who drives for a living could use it.

He could. The tool is BoardWise, a read-only educational MCP server (a set of tools that Claude can use) listed as a plugin on the Claude marketplace. Its listing names nurses, physicians, pharmacists, social workers and CDL holders as intended users, and it ends the list with "and others," so those five groups are not the whole audience. What the users share is a professional license and a state licensing-board matter. Both siblings fall within the named groups, he as a CDL holder and she as a nurse, and either would receive general educational information, not legal advice.